# Method contracts for a Python desktop driver on Claude's computer toolset

In the Claude Python SDK, a driver for the computer use tool subclasses the beta class `BetaAbstractComputerToolset20260801` and wraps your own control layer, such as a VNC client or `xdotool`. Each tool method receives a `BetaToolsetCallContext` and a typed input.

| Method | Input used | Returns |
|---|---|---|
| `screenshot` | none | `BetaScreenshotResult(data=data, media_type="image/png")`, where `data` is a base64 PNG |
| `cursor_position` | none | `BetaComputerCursorPositionResult(x=x, y=y)` |
| `left_click` | `input.coordinate`, `input.text` | `None`; Claude reads "Clicked." |
| `type` | `input.text` | `None` |
| `key` | `input.text`, `input.repeat or 1` | `None` |

Claude's coordinates are pixel positions in the screenshot image. For `left_click`, the coordinate is `[x, y]`, or `None` for a click at the cursor, and the text is a modifier to hold, such as `"shift"`.

The base class, the context type, and the result types are imported from `anthropic.tools.computer`. Input types such as `BetaComputerKeyInput` are imported from `anthropic.types.beta`. Setup and teardown look like this, with `display` as your wrapper:

```python
from anthropic.tools.computer import BetaAbstractComputerToolset20260801


class MyDesktop(BetaAbstractComputerToolset20260801):
    def __init__(self, display, **options):
        super().__init__(**options)
        self.display = display

    def close(self) -> None:
        super().close()
        self.display.close()
```

Calling `super().close()` first ensures that no call is still using the desktop when the display closes.

Failures have a contract too. The SDK doesn't hide local paths in a computer tool's error text or returned text, and Claude reads both, cut at 4,096 characters. Catch exceptions inside each tool and raise `ToolError` with text you wrote.